**Getting a user's file into an MCP tool, or a file back out to Claude**

Suppose someone tells Claude, "Save this PDF to my folder in your product," and the connector's tool needs the actual PDF. Or someone requests an export, and the tool has to hand the file over to Claude. Claude connectors handle both cases with file transfers, which rest on an experimental MCP extension. Movement from Claude to the tool on the remote MCP server is called an upload, and movement from the tool to Claude is called a download. A developer can build either one or both.